Knowing how many pixels wide and tall your upload was is the prerequisite for mapping Claude's coordinates back onto an original, because the resized dimensions are calculated from those two numbers. A PNG you uploaded supplies them. A document whose pages the Claude API converts to images on its servers, at a size you don't choose, does not. For this reason coordinate rescaling is unsuitable for PDF uploads; rendering each page to an image yourself and pre-resizing it is the approach that works.